Human agents focusing on complex issues that require expertise, with gains in customer satisfaction and employee development, is the outcome one product leader predicts. It would follow from businesses applying generative AI, including Q, to self-service use cases that are ambiguous and highly fluid. The prediction was made by Jack Hutton, Principal Product Manager for Amazon Q in Connect, and Anthropic quotes it on its customer support solutions page.